**Missing Claude Code binary after `pip install`, for example on ARM64 Windows**

A developer on ARM64 Windows may run `pip install claude-agent-sdk` and end up without a Claude Code binary. The cause is that pip installed the source distribution of the Python Claude Agent SDK, which carries no binary, and not a platform wheel. Any install that gets the source distribution has the same gap. A native Claude Code install solves the problem, because the Python SDK locates Claude Code through the `PATH`.